Visitors walk up to a museum's question kiosk in scattered bursts, sometimes forty minutes apart. Each request to Claude begins with the same long exhibit guide, and the developer has been considering dummy requests on a timer to keep that guide stored between visitors. Prompt caching in the Claude Messages API offers a one-hour TTL (time to live, the lifetime of a cache entry). She gets it by adding `"ttl": "1h"` to the `cache_control` marker on the last block of the stable prefix, which here is the guide.

```json
{
  "model": "claude-opus-5-6",
  "max_tokens": 16000,
  "system": [
    {"type": "text", "text": "<exhibit guide...>", "cache_control": {"type": "ephemeral", "ttl": "1h"}}
  ],
  "messages": [{"role": "user", "content": "Who painted the mural in the lobby?"}]
}
```

In the raw HTTP body, `type` remains `"ephemeral"`, and `ttl` is a second key with the string value `"1h"`.